**Which host and body fields does a server-side revoke of a Linked billing connection take?**

POST JSON to `https://auth.claude.com/v1/oauth/revoke`. The body holds your `client_id`, a fixed `client_assertion_type`, your app's client assertion JWT, and the `connection_id` (`ocon_…`) that you saved when linking the customer. This Python version uses `httpx2`, which comes with the Anthropic SDK, and reads the JWT from the file that `CLIENT_ASSERTION_FILE` names:

```python
import os
from pathlib import Path

import httpx2

jwt = Path(os.environ["CLIENT_ASSERTION_FILE"]).read_text().strip()

response = httpx2.post(
    "https://auth.claude.com/v1/oauth/revoke",
    json={
        "client_id": "clid_01ABcDeFgHiJkLmNoPqRsTuV",
        "client_assertion_type": "urn:ietf:params:oauth:client-assertion-type:jwt-bearer",
        "client_assertion": jwt,
        "connection_id": "ocon_01HV9Z",
    },
    timeout=10,
)
if not response.is_success:
    raise RuntimeError(f"Revoke failed: {response.status_code} {response.text}")

print(response.json()["revoked_connection_ids"])
```

A successful revoke stops new requests that bill the customer until you exchange the code of a new approval. Claude Platform OAuth is in beta, so endpoints and parameters can change.